Before approving a pilot, a security reviewer asks for a plain list of what an agent's commands can contact and where they can save files. For the OpenShell demo in Anthropic's `claude-quickstarts` repository, which runs Claude Managed Agents sessions in NVIDIA OpenShell sandboxes, the list is short. A sandbox can reach six routes on `api.anthropic.com` and no other host. Four of those routes concern the sandbox's own session, and two concern work items, the queue entries for sessions, in its own environment. For writing, only `/workspace` and `/tmp` are open. The limits come from the demo's `policy.yaml`, which OpenShell enforces outside the agent's process. The reviewer should also note that they apply to the sandbox only: `web_fetch`, `web_search`, and MCP servers run on Anthropic's side.